The AWS Core plugin's listing in the Claude plugin marketplace names specific database services that its skills help select and operate. They include Aurora PostgreSQL/MySQL, Aurora DSQL, RDS, Oracle Database@AWS, DynamoDB, DocumentDB, Keyspaces, Neptune, and Timestream. The plugin as a whole is for building, deploying, and operating applications on AWS.